# Images and text in a deployment's initial user message

The Anthropic Terraform provider (`anthropics/anthropic`) is public beta software for managing an Anthropic organization and Claude Managed Agents resources as code. Its `anthropic_beta_deployment` data source reads a deployment, which is a configured instance of an agent bound to an environment, credentials, initial events and an optional schedule. Initial events are sent to each session immediately after the session is created, and one kind of initial event is a `user_message`, whose `content` is a list of content blocks.

Text blocks are the simplest. A block at `initial_events.user_message.content.text` has a single read-only String attribute, itself named `text`, and that attribute holds the text content.

Image blocks take more structure, because the picture can be supplied in three ways. The `source` attribute at `initial_events.user_message.content.image.source` has these variants:

- `base64` carries the image inline, in the attributes `data` and `media_type`.
- `file` points to a previously uploaded file through its ID, `file_id`.
- `url` holds an attribute named `url`, the URL of the image to fetch.

Of the three, only `base64` has two attributes. At `initial_events.user_message.content.image.source.base64`, `data` is the base64-encoded image data and `media_type` is the MIME type of the image. The provider's reference page gives "image/png", "image/jpeg", "image/gif" and "image/webp" as example values for `media_type`. Both `data` and `media_type` are Strings, and both are read-only, like the rest of `initial_events` in this data source.